**Code review: a scripted UI test that relies on computer use**

The pull request adds this line to a nightly script, and its description says that the job authenticates Claude Code through Amazon Bedrock:

```bash
claude -p "Launch the app, click through onboarding, and screenshot each step."
```

The prompt expects computer use, the Claude Code CLI feature that lets Claude open apps, click, type and see the screen through the built-in `computer-use` MCP server. Two things block it.

**Blocker 1: the `-p` flag.** This flag runs Claude Code in non-interactive mode, where computer use isn't available. The feature works only in an interactive session, so this prompt has to be typed into one.

**Blocker 2: the provider.** Computer use requires authentication through claude.ai. Amazon Bedrock doesn't provide it, and moving the job to Google Cloud's Agent Platform or Microsoft Foundry wouldn't help, because those third-party providers are excluded as well.

**Suggested change.** Remove the line from the script. A developer on macOS 14 or later, signed in through claude.ai on a plan that includes computer use, can send the same prompt interactively. Eligible plans are Pro, Max and Ultra, plus Team and Enterprise in public beta, where v2.1.336 or later and an Owner's approval are also required.

**Is screen control needed at all?** Neighboring features may suit the work better. Claude in Chrome handles browser automation if the onboarding flow is web-based. MCP connects Claude to structured tools and APIs if the app exposes one. Sandboxing addresses a separate concern, which is isolating the filesystem and network access of Claude's Bash tool.